# Worked example: writing the shared question and tasks for a history lesson

Suppose a teacher asks the `k12-lesson-differentiation` skill (anthropics/k12-teacher-skills repository) to tier a history lesson in which students analyze two primary sources. The skill's social studies reference tells Claude how to record the question and tasks in `differentiation.json`.

**Step 1: Store the question.** The lesson's essential or compelling question goes in `shared.anchor_task`.

**Step 2: Give each task its own key.** The source analysis tasks that all tiers share go in `shared.t1` through `shared.tN`, one task per key. A lesson with two shared tasks therefore uses `shared.t1` and `shared.t2`.

**Step 3: Write both facets.** Each key has this shape:

```
{teacher: "the difficulty and what to watch for, as a plain sentence", student: <the task>}
```

For an illustrative first task, the `teacher` value might say that students often summarize the document without naming its author's purpose. The `student` value might ask students to identify who wrote Source A and why.

**Step 4: Respect copyright.** The reference tells Claude not to reproduce primary source text or curriculum source-set descriptions verbatim. Source A is supplied as a citation and pointer only. The analysis task that students read has to be original, so Claude writes the `student` value itself.

**Step 5: Pull tasks into the worksheets.** Each worksheet draws its tasks one at a time with a block of this form, followed by a workspace block:

```json
{"type": "from_shared", "key": "tN", "label": "N"}
```

The task text is identical on all three tiers and is never re-typed.